A biostatistician opening a trial write-up hopes to find dose arms and side-effect rates in rows rather than buried in paragraphs, and to see where the evidence is uncertain. In the Clinical Trial Forecast skill (anthropics/life-sciences on GitHub), the `trial_checklist_condense` prompt sets out how Claude builds the body of `analysis_markdown`, the analysis document for one trial.

After the title line comes one section per worker group, in the order supplied by the `{{group_titles}}` placeholder. Each section is a tight narrative of what the answered items established, with numbers, citations and the confidence wherever it is not high. When items returned tabular data, the section also gets a short table. The prompt's examples are arms/doses, endpoints, per-arm responder n/N, AE (adverse event) rates and discrepancies. The table is conditional: it is called for only when the items returned such data.